Custom connectors for Claude are built and added using remote MCP. A connector gives Claude access to another application, and MCP is the open standard that connectors are built on. In a Claude Enterprise deployment, an administrator who is asked to make a custom connector available should learn how one is built and added, because that understanding tells them what they are approving.